**My Claude design is supposed to have comments, but I tab through it and my screen reader finds none. Where are they?**

Most likely comment mode is off. Every comment on a Claude Design design or a Claude Slides deck has a marker on the artifact, but those markers exist only while comment mode is on. Go to the "Comment" button in the artifact panel's header and press Return or Space (Enter or Space on Windows) to switch it on; the button's name becomes "Done commenting." Now Tab can reach the markers. Each marker is named with the author of its comment, which tells you whose comment you've landed on before you open it.